Reviewing a junior colleague's pull request, a tech lead notices that a Zoom endpoint path was copied from a sample workflow, and she wonders which file should settle the spelling. For the Conference Room Connector (CRC) API, the Zoom plugin in Anthropic's knowledge-work-plugins repository assigns the roles clearly. Its reference file `skills/rest-api/references/crc.md` states that its methods and paths are generated from the official Zoom API Hub `paths` object, and that the file is meant for endpoint discovery and inventory. The `../examples/` folder serves a different purpose: it is for orchestration patterns and is not the canonical source of path names. She therefore checks the path against the tables in `crc.md` and uses the examples only for orchestration patterns.